`/context all` and `/doctor` are two Claude Code commands that help manage CLAUDE.md instruction files. Running the first shows a list under **Memory files**, which confirms which files loaded:

```text
/context all
```

The second runs a checkup that you can use to trim a CLAUDE.md file that is already checked in:

```text
/doctor
```